An organization with no identity provider or single sign-on set up in Claude can still have its members connected to supported apps on first use, subject to what each app itself requires. The admin's step is to pick Claude as the identity source, a choice made separately for every supported connector. Making that selection is how Claude auto-connect is turned on.